The two Claude Models on Google Cloud offerings, Anthropic managed and Google managed, have identical model support for on-demand compaction. Each provides the beta through the Messages API on 17 models, and those are the same 17 that Microsoft Foundry (hosted on Anthropic) supports. On-demand compaction lets an application send the `compaction` parameter with the `compact-2026-09-04` header and receive a signed summary block that replaces earlier messages. Picking one management option over the other leaves the model choice unchanged.